Building muscle memory for more technical usage, and then letting trainees pick the product they preferred for regular work, was the reasoning behind a change in PwC's internal training plan. The original thought had been that the chat version of Claude was the best fit. According to PwC partner Ussama Baggili, the firm set that plan aside and held the training in VS Code using the Claude Code command-line interface (CLI).